**Should my config say `claude-opus-5-6-latest`, or is there some longer official name I need to look up?**

Neither. On the Claude API, Claude Opus 5.6 has exactly one model ID:

```text
claude-opus-5-6
```

The ID is fixed. It ends without a date suffix, and Anthropic provides no separate alias for it, so there is no second name to choose between. Put that string wherever your Messages API code currently names a model such as `claude-opus-5-5` or `claude-sonnet-5-6`. Test before you deploy, though, because a request that works on your current model can return a 400 error on Claude Opus 5.6 when the ID is the only thing you changed.